**What an MCP tunnel leaves to the upstream server**

An MCP tunnel, in research preview on Claude Platform, delivers encrypted traffic to the upstream server (your private Model Context Protocol server) and does not authenticate to it. This holds in Claude Managed Agents and in the Messages API alike. When the server requires OAuth or a bearer token, you provide it exactly as you would for an MCP server with no tunnel. For Messages API requests, the MCP connector offers `authorization_token` among its `mcp_servers` options.